**Glossary: terms that get confused around Claude Haiku 5.5**

**System prompt (published).** Anthropic releases the text of the system prompt that Claude Haiku 5.5 uses on claude.ai and in the Claude apps. Read it to see what instructions the model has in those products.

**System card.** The name is similar, but the document is different. The system card for Claude Haiku 5.5 is Anthropic's record of the model's safety evaluations and deployment decisions.

**Model deprecations.** This is the reference that lists lifecycle status and retirement commitments. It covers every Claude model, so a team that runs Claude Haiku 5.5 next to other Claude models can check all of them in one place.

**Amazon Bedrock.** One of the platforms that offer Claude Haiku 5.5. The model ID there is `anthropic.claude-haiku-5-5`.

**Amazon Bedrock (bedrock-runtime).** A platform entry of its own, separate from the one above, with the ID `global.anthropic.claude-haiku-5-5`.

**Claude Platform on AWS.** A third option, distinct from both Bedrock entries. It uses the unprefixed ID `claude-haiku-5-5`, the same string as the Claude API. Saying "we run Haiku on AWS" therefore leaves three possibilities open.

**Minimum cacheable prompt length.** The smallest prompt that qualifies for prompt caching. For Claude Haiku 5.5 the figure is 512 tokens: a 600-token prompt reaches it and a 300-token prompt does not.

**Cache read.** Input served from the prompt cache. On Claude Haiku 5.5 it costs $0.01 / MTok (per million tokens) for prompts up to 100,000 tokens and $0.05 / MTok for longer ones. The rate differs by model, so these figures do not carry over to other Claude models.